**Non-LLM processing inside a chaining workflow**

A chaining workflow, which divides a large task into sequential requests to Claude, gives the developer the option of doing non-LLM processing between each task. Non-LLM processing is work done without a large language model. It is optional, so a chain can also move straight from one Claude request to the next. This ability makes chaining useful in Claude API applications where outputs need to be processed or validated between steps.